**Test plan: fixtures for a Python function that summarizes Purview labels**

The function below summarizes `purview_sensitivity_labels`, the beta Compliance API field in which Claude Enterprise organizations can see a file's Microsoft Purview sensitivity labels. The field is an object with a `type` and a `labels` array, and `record` is a parsed file metadata response.

```python
KNOWN_TYPES = {"found", "unreadable", "not_applicable", "not_checked"}

def summarize(record):
    info = record.get("purview_sensitivity_labels")
    if info is None:
        return ("no_answer", [])
    kind = info["type"] if info["type"] in KNOWN_TYPES else "not_checked"
    entries = info.get("labels") or []
    return (kind, [(e["label_id"], e.get("label_name")) for e in entries])
```

Each fixture stands for a response that the API can send.

1. **Bare entry.** Supply a label with only `label_id`, the label's GUID. The function must succeed, because `entra_tenant_id`, `set_at`, `has_protection`, and the other fields may be absent or `null`.
2. **Nameless entry.** Omit `label_name`. Files uploaded before December 9, 2026, lack it, and some later files never stored a name. Activity Feed data doesn't include it, although file metadata and chat messages can.
3. **`unreadable`.** This value covers a label that Anthropic couldn't read, as with a damaged, password-protected, or older-format Office file. It must stay distinct from the next case.
4. **`not_applicable`.** Anthropic doesn't read labels from this kind of file. An image is the typical fixture.
5. **`not_checked`.** Either Anthropic didn't read the labels, as happens above 30 MiB, or the read didn't finish.
6. **Unfamiliar `type`.** Pass a string outside `KNOWN_TYPES` and expect `not_checked`, the required treatment for any other value.
7. **Missing and `null` field.** Both must return `no_answer`.